Higher effort levels consume more tokens, so Claude Enterprise admins may want to limit how high members can go. They can set a maximum for each model on a role, and an organization-wide maximum that no role may exceed. A member holding several roles gets the most permissive maximum among them. These limits are effort caps; enforcement covers most Claude products but not yet Claude in Chrome or Claude Security.